**The brand-voice-enforcement skill: an overview**

Brand Voice is a Tribe AI plugin for Claude Cowork, kept in the partner-built folder of the anthropics/knowledge-work-plugins GitHub repository. One of its skills, brand-voice-enforcement, applies a user's existing brand guidelines to sales and marketing content. It loads the guidelines, applies voice constants and tone flexes, validates the output and explains the brand choices that were made.

The skill is meant for content requests such as "write an email", "draft a proposal", "create a pitch deck", "write a LinkedIn post" or "write a Slack message". Phrases about brand fit also trigger it, including "on-brand", "write in our voice", "make this sound like us" and "this doesn't sound on-brand". Two neighbouring jobs fall outside it: generating guidelines from scratch belongs to the guideline-generation skill, and discovering brand materials belongs to discover-brand.

The enforcement workflow has five steps:

1. Analyze the content request.
2. Apply voice constants.
3. Flex tone for context.
4. Generate content.
5. Validate and explain.

Steps 2 and 3 rest on a model that the skill calls "voice constant, tone flexes". Voice is the brand's personality, and it stays constant across all content. Tone adapts by content type and audience. To apply voice, the skill directs Claude to use the "We Are / We Are Not" attributes from the guidelines, to incorporate approved terminology while rejecting prohibited terms, and to follow the messaging framework and value propositions.